# Triage Questions for a Zoom Video SDK Web App

These answers follow the `video-sdk/web` skill of the partner-built Zoom plugin for Claude, published in anthropics/knowledge-work-plugins. The skill covers the Zoom Video SDK for Web, a JavaScript library for custom video sessions in the browser.

**Is a CORS error to `log-external-gateway.zoom.us` a problem?**
No. The skill calls these CORS (cross-origin resource sharing) errors harmless. COOP/COEP headers (Cross-Origin-Opener-Policy and Cross-Origin-Embedder-Policy) block the telemetry requests, and SDK functionality is not affected. The skill makes this statement about that host specifically.

**Does the app have to register event listeners?**
Yes, and the skill flags this as critical: the SDK is event-driven, so the application must listen for events. Receiving a screen share, for example, depends on handling `active-share-change`:

```javascript
client.on('active-share-change', async (payload) => {
  if (payload.state === 'Active') {
    await stream.startShareView(canvas, payload.userId);
  } else {
    await stream.stopShareView();
  }
});
```

**Where in the skill does each kind of answer live?**
There are four folders:

- `troubleshooting/` holds the common issues guide.
- `references/` holds the web API reference and the events reference, which lists all event types.
- `examples/` holds working code for session join, video rendering, screen share, event handling, chat, command channel, recording, transcription, React hooks and framework integrations.
- `concepts/` holds the SDK architecture pattern and a 4-level singleton hierarchy guide for navigating the SDK.